Lena administers Claude for a mid-sized software company. Several teams have asked her to link their tools to Slack channels, and she wants to know which tool unlocks which kind of work before she starts.

In Claude Tag (Claude in Slack), a tool an admin links for a channel is called a connection, and connections fall into six categories:

- Knowledge and docs (Google Drive, Notion, Confluence): finding answers in docs
- Issue tracking (Linear, Jira, Asana): turning threads into tickets and tracking projects
- Data warehouse (BigQuery, Snowflake): answering data questions with charts
- Go-to-market (Salesforce, HubSpot, Gong): pulling deal and account state
- Monitoring (Datadog, Sentry, PagerDuty): watching monitors and alerts
- Code (GitHub): fixing bugs, opening pull requests and following CI

Lena can match each team's request to a category, for example PagerDuty for the on-call channel and GitHub for engineering.